An operations director reads the overnight report on his phone before the meeting and wants something short, with the detail somewhere he can open later.

The morning-plant-pulse skill in Anthropic's Claude for Manufacturing plugin replies with a summary of about 150 words, 200 at most. It adds one line per day record (the stored record of a production day) giving the key, `data_complete`, any gap and whether it was stored. The full page is on the dashboard or in a file. If the publish returns no URL, the page is saved and its path named:

```
pulse-output/operations-<site>-<YYYY-MM-DD>.html
```

The full page is printed in the reply only when nothing was published and no file can be written. A request that picks or skips sections is treated differently: it isn't the whole report, so those sections go in the reply in full.